The Abacum plugin for Claude is built, according to its Claude marketplace listing, for FP&A (financial planning and analysis) and finance teams and for the business leaders they plan with. It lets these users ask Claude about their business and receive answers straight from the data held in Abacum, a business planning platform.